**Decision guide: choosing a path and a scope in the Code Modernization plugin**

**Which kind of move is it?** The Code Modernization plugin for Claude Code has one word for each.

- Staying with the same technology on a newer version is an *uplift*. The work follows the delta catalog, which lists what the newer version breaks among the things this code actually uses.
- Rewriting in another technology is a *transform*.
- Rebuilding on a new architecture is a *reimagine*.

**How large is the system?** For a system in the millions of lines, the plugin's README advises taking one module or unit at a time.

**Can the size index set the budget?** It cannot. The index from the `assess` step is a relative measure, useful for ranking one system against another. The README says it is never a schedule or a cost.

**How much work will start at once?** Steps are carried out by agents, each a separate Claude worker that does a single job, such as reading a module or checking a rule, and reports back. Heavy steps launch many together. In the plugin's test runs the heaviest step, `extract-rules`, started 50 to 200 of them. Read the agent count that every fan-out step states, and expect `extract-rules` to ask before a big run.

**When does building begin?** The brief is the phase-by-phase written plan, and commands build nothing before the user approves it. The pilot is the first small unit taken end to end, and its lessons are written down before the rest is attempted.